Claude Academy's Claude for nonprofits collection has a part headed "Work smarter with Claude", which sorts resources into five areas of nonprofit work:

- Fundraising and development
- Programs and volunteers
- Measurement and evaluation
- Finance, strategy, and governance
- Communications and marketing

The collection also covers connecting tools, under the heading "Connect your nonprofit tools".